To find out whether your account may use a given Claude model in Amazon Bedrock, first see whether it is one that every Bedrock customer can use: Claude Haiku 4.5, Claude Opus 4.7, Claude Sonnet 5, Claude Opus 4.8, Claude Fable 5 or Claude Fable 5.1. Any other model has criteria that Bedrock sets for it individually, and the place to read them is the Amazon Bedrock model access page in the AWS console.